**Printing Claude's first reply from an AWS workload**

To see a reply after wiring up Workload Identity Federation in Python, pick the first text block out of the response:

```python
print(next(block.text for block in message.content if block.type == "text"))
```

The `message` object comes from the request below, where `client` is an Anthropic Python SDK client created with `WorkloadIdentityCredentials`:

```python
message = client.messages.create(
    model="claude-opus-5-6",
    max_tokens=1024,
    messages=[{"role": "user", "content": "Hello from AWS"}],
)
```

A model name, a token limit and a user message are what this example hands to `client.messages.create`.